A team lead named Marcus receives security write-ups as long paragraphs, and his developers cannot tell which line to open or which problem to fix first. He wants a numbered list with ratings. The Claude Cookbook recipe "The vulnerability detection agent" (April 22, 2026; Python Claude Agent SDK, `claude-opus-4-7`) shows that format in its refined sample `THREAT_MODEL.md`, written for a small demo C program, `canary.c`, with planted bugs. The "Threats" table has six columns:

```
| id | threat | surface | asset | impact | likelihood |
```

The rows run from T1 through T11. The code-level threats, T1 to T5, cite line numbers: T1 points to `canary.c:8-9` and T5 to `canary.c:27`. A developer can refer to a threat by its id and go straight to the lines. Running the agent on real code requires authorization to assess it.